**Decision guide: is it worth reading the workflow?**

An agent in Claude Managed Agents (beta) that uses dynamic workflows writes a workflow, and a workflow run carries it out in phases across threads, each a separate event stream in the session. Seeing the workflow text means asking that agent to print it, and the session is charged a paid turn for the reply. The question is when that turn earns its cost.

| Your situation | Read the workflow? |
|---|---|
| Improving the quality, cost or speed of a run that already happened | Yes, before editing the agent or your client code |
| The first run after a change to the agent's system prompt has finished | Worthwhile |
| A phase is open but no thread gets created | Worthwhile, once no run is open |
| Results differ from one run to the next | Worthwhile |
| Following a run as it progresses | Not needed |
| Reporting a run's result | Not needed |
| Reporting a run's cost | Not needed |

The first row holds even when the event timings appear to name the culprit. Timings record when each phase and thread ran. They do not record what the workflow made a phase or thread wait for, so a gap in the timeline can have a cause that only the workflow shows. The row also holds when the change you have in mind sits entirely in your own client code.

The last three rows cover routine operation. A client that watches `workflow_run.created` and `workflow_run.status_ended`, and prints `event.result.type` when a run ends, has no reason to spend a turn on the workflow text.